**I'm new to this and trying to add the Claude Science plugins, but the setup window never opens. Earlier I also got "Claude Science needs to be set up first." What am I doing wrong?**

Both problems start with the same fix, which is a page reload.

When the setup window fails to open, reload the page and try adding the plugins again. Do the same if Claude shows a notice that Claude Science couldn't be turned on.

The message "Claude Science needs to be set up first" takes one more step. Reload the page, then go to claude.ai/science and add Claude Science there. Keep in mind that Claude Science is in beta and requires a paid Claude plan.